**Do trainees have to launch PwC's Claude Code coach plugin by hand?**

No. PwC partner Ussama Baggili told Anthropic that the coach plugin is triggered upon session start, and the user sees it upon first interaction. The plugin is a training aid that PwC built to guide people through its Claude Code session. Baggili described the wiring this way: the plugin is connected to a project distribution, that distribution contains a CLAUDE.md file, and the CLAUDE.md file points to a coaching workflow for Claude. Once triggered, the coach walks the trainee through the steps that lead to their first prompt.